Kofi notices that he can reach his Claude Code orchestrator's health and metrics pages from a different machine. His only monitoring agent runs on the same host as the orchestrator, so he wants local access alone.

By default, the Claude Code self-hosted orchestrator (public beta on Team and Enterprise plans) serves `/healthz` and `/metrics` on every network interface. The flag `--health-host 127.0.0.1` limits both endpoints to the loopback address:

```
claude self-hosted-runner orchestrator --hooks-dir /etc/claude/hooks --health-host 127.0.0.1
```

After the change, clients that connect over the network fail, so Kofi first confirms that nothing on another machine depends on those endpoints. `127.0.0.1` is the only accepted value, and any other makes the orchestrator exit at startup. The flag requires Claude Code v2.1.334 or later.